Callbacks such as `onSessionJoin` never fire in a Zoom Video SDK Linux bot that waits in a `while (running) { sleep(); }` loop. The session-join example in the partner-built Zoom plugin, part of Anthropic's knowledge-work-plugins repository, lists this under "Callbacks not firing" and explains that the SDK internally uses Qt/GLib for event dispatching, so a sleeping loop delivers none of its events. The remedy it states as a must is to block on a GLib main loop:

```cpp
g_main_loop_run(g_loop);
```

Here `g_loop` is a `GMainLoop*`, and the function to call is `g_main_loop_run`.